**I always heard that fewer auth rules means less to go wrong, so I want one broad Claude API federation rule for our `dev` and `analytics` Kubernetes namespaces. Sound right?**

For Workload Identity Federation (WIF), the recommendation runs the other way. Give each namespace a distinct federation rule and a distinct Anthropic service account, rather than widening one rule to cover both.

A federation rule maps matching Kubernetes tokens to the Anthropic service account (`svac_...`) named in its `target`. Your setup would have two rules, for example one matching `system:serviceaccount:dev:worker` and one matching `system:serviceaccount:analytics:worker`, each targeting its own service account. Each pod then gets its own rule's `fdrl_...` ID in `ANTHROPIC_FEDERATION_RULE_ID`.

Avoid stretching the subject to `system:serviceaccount:*`, which lets any pod in the cluster obtain an Anthropic token.